A drone-mapping startup sends its developers' Claude Code traffic through an in-house gateway, set with a custom `ANTHROPIC_BASE_URL`. The company manages its own encryption key on Claude Platform, and the platform engineer asks whether the operational data that Claude Code reports about itself falls under that key.

In this setup it doesn't. When Claude Code connects through an LLM gateway or proxy, customer-managed encryption keys (CMEK) do not apply to Claude Code's operational telemetry. That telemetry is among the data encrypted with Anthropic's key.

If the team prefers not to send it, the telemetry can be turned off by setting the `DISABLE_TELEMETRY` environment variable to `1` in the environment where Claude Code runs:

```bash
export DISABLE_TELEMETRY=1
```

The engineer can add this line next to the place where the gateway's base URL is already configured.